Medical breakthroughs that happen faster and reach the patients who need them most are the hoped-for result in one vision of AI's future in life sciences. The role given to AI in that vision is to augment human expertise. Behind it is a claim about time: each hour that scientists are spared from administrative tasks can go to innovation instead. Anthropic makes this argument, as a picture of the future, in its customer case study of Bluenote, a company whose AI agents for life sciences organizations are powered by Claude.